**Why the account team comes first for some Google Cloud customers**

Anthropic-managed storage, not your own Cloud Storage bucket, may be where Sealed Safety Data goes in the beginning. That possibility applies to Claude Models on Google Cloud (Anthropic managed) when the organization uses Legacy Zero Data Retention, and it is the reason to consult your Anthropic account team ahead of any selection or attach. In the Claude Console, these organizations enter the Enterprise Frontier Safeguards (EFS) beta through a newly created workspace, picking both the **Enterprise Frontier Safeguards** card and the bucket during creation.